`otel.Tracer("my-service").Start(ctx, "summarize_issues")` starts an OpenTelemetry span in Go and returns two values: a new `ctx` and the `span`. Passing that returned `ctx` to an Anthropic Go SDK call nests the SDK's span under yours. The line `defer span.End()` closes your span when the surrounding function returns.

```go
ctx, span := otel.Tracer("my-service").Start(ctx, "summarize_issues")
defer span.End()

message, err := client.Messages.New(ctx, params)
```